**My code-review workflow in the Claude Code GitHub Action fired, yet Claude left no review on the PR. Are there pull requests it deliberately ignores?**

Yes. When the Claude Code GitHub Action runs the `code-review` plugin's skill, Claude passes over several kinds of pull requests:

- drafts
- closed pull requests
- pull requests it judges not to need a review, for example automated or trivial ones
- pull requests that already carry a comment from Claude

Check your PR against that list first. A draft is skipped while it remains a draft, and including `ready_for_review` in the workflow's `pull_request` types makes the workflow run when the PR is marked ready for review.